**From what a reviewer sees to the field behind it**

Opening a case in a `/claude-api hillclimb` report on a Claude-powered app reveals several things supplied by that case's `results.jsonl` row. The complete prompt text comes from `prompt`. The group that the case primarily falls under is the first element of the ordered `tags` list, so `["topic-a", "hard"]` groups by `topic-a`. Images, files or URLs alongside the prompt come from the optional `attachments` list, whose items have the shape `{kind: "image"|"file"|"url", ref, alt?}`. Arbitrary details in the transcript header come from another optional key, the dict named `meta`.